**Q: Where do I declare my own function for a Claude Managed Agents agent, and who executes it? Using Python.**

Declare it as a custom tool in the same `tools` array that holds the built-in toolset. In Claude Managed Agents (beta), the entry takes `"type": "custom"`, a `name`, a `description` and an `input_schema`:

```python
{
    "type": "custom",
    "name": "lookup_order",
    "description": "Look up one order by its ID. Returns the status, the items, and the delivery date.",
    "input_schema": {
        "type": "object",
        "properties": {
            "order_id": {
                "type": "string",
                "description": "The order ID from the ticket",
            },
        },
        "required": ["order_id"],
    },
}
```

Your application runs the tool. That makes two things your responsibility: validating the input of each call in your application, and limiting what the tool can touch.